An office manager asks Claude for a room with a projector for six people at 2 p.m. tomorrow. Claude offers a room that has no projector and books it for two in the morning, and nothing reports a failure.

The cause lies in the company's MCP server, which gives Claude tools for booking rooms. Its tool `find_available_rooms` is described only as "Find rooms that are available for one hour and seat enough people," with the inputs `day`, `hour`, and `people`. The tool doesn't check equipment, and it reads `hour` on a 24-hour clock, so 2 means two in the morning. Neither fact is written where Claude can read it, so Claude has to guess, and a wrong guess here produces no error message. The developer should add sentences stating that the tool doesn't check equipment and that `hour` uses a 24-hour clock.